Permitted fallback targets for Claude Fable 5.2 are other models on which a retry can run. The Claude API treats such a retry like any turn that runs on another model. Most models can't read Claude Fable 5.2's thinking blocks, which contain its reasoning, so the API drops those blocks for the retried turn. The exceptions are the models that keep this reasoning: Claude Mythos 5.2 and Claude Opus 5.6. Dropped blocks aren't billed, and the request succeeds.